Halting background work in Claude Code takes an identifier: a task ID for a running background task, or an agent ID or name for a named background agent or a teammate on an agent team. An ID with no matching task produces an error that shows the ID and description of each running background agent, even those another agent spawned. The tool that handles this is `TaskStop`.